`isVideoOff`, `isAudioOff` and `app_privilege_token` are three join parameters set in the "Transcription Bot (Linux)" guide of the partner-built Zoom plugin for Claude. `isVideoOff` is `true` because the bot doesn't need video. `isAudioOff` is `false` because transcription needs audio. `app_privilege_token` carries the OBF token, which is used for joining external meetings. In the code, `params` refers to `join_param.param.withoutloginuserJoin`.

```cpp
params.isVideoOff = true;   // Bot doesn't need video
params.isAudioOff = false;  // Need audio for transcription
params.app_privilege_token = obf_token;  // From Step 1
```